Five default branches give a lawyer a first menu of actions once a subpoena has been triaged: draft the X, escalate, get more facts, watch and wait, and something else. None of them is fixed, since Claude is expected to adapt them to the particular triage instead of repeating them unchanged. Together they form the next-steps decision tree at the end of the subpoena-triage skill, which ships in the litigation-legal plugin of the claude-for-legal repository from Anthropic.